### Two services, two minor releases, one API version

**Question:** We run two Go services against the Claude API. Both are on major version 2 of the Anthropic Go SDK, but one is several minor releases behind. I'm worried that they're talking to different API versions. Are they?

**Answer:** They aren't, because the minor number doesn't pick the API version. In the Anthropic Go SDK, the major version does: your requests use whichever Claude API version was current at the time that major version of the SDK was released. Both of your services import `github.com/anthropics/anthropic-sdk-go/v2`, so both use `2026-10-21`, the API version that arrived in the SDK with release 2.0.0. Expect a difference in API version when the services are on different major versions of the SDK.